**Q: New to this. My API uses a username and password. For a Basic credential on Claude Code's self-hosted Agent Proxy, do I store `user:password` as the secret?**

Store the password alone. A secret reference is a `secret:<id>` value saved on claude.ai that names an entry in the proxy's secrets file, and for a Basic credential the value behind that entry is only the password.

The username goes in the credential form on claude.ai, typed as plain text. It must not be empty, and it must not contain a colon or a control character. The proxy joins the username and the password with a colon and sends them in an `Authorization: Basic` header, so you don't combine them yourself.